An organization that accesses Claude Code through the API can cap spend at two levels. The organization's spend limit is one, and workspace spend limits are the other. Setting those workspace limits and viewing reports on cost and usage both happen in the Claude Console. Teams and Enterprise plans differ, since they manage Claude Code spend on claude.ai.